Earlier thinking blocks and outdated tool output don't need separate requests to be trimmed. Context editing on the Claude API (beta header `context-management-2025-06-27`) lets a single call remove both, with each strategy configured independently. A developer reviewing such a configuration should check the first slot of the list, because the thinking strategy is required to occupy it whenever more than one strategy is present. In practice, the `edits` array under `context_management` starts with `clear_thinking_20251015` and continues with `clear_tool_uses_20250919`.